**`drop_block` as a recovery setting**

`"drop_block"` is a value of `thinking.block_binding.prefix_mismatch_behavior` on the Claude API. It recovers a request from the "bound to a different conversation" 400, which models such as Claude Sonnet 5.6 return when the system prompt, tool list or an earlier message changed after a thinking block was produced. Resending with this setting is an alternative to stripping thinking blocks by hand:

```json
{"thinking": {"block_binding": {"prefix_mismatch_behavior": "drop_block"}}}
```

The field is in beta, so the resent request needs `thinking-binding-controls-2026-08-01` in its `anthropic-beta` header.